A dental supply distributor's reorder agents record each clinic's buying habits in memory store files, and the operations lead wants those notes to survive an upgrade of self-hosted Claude Managed Agents to 0.20.0. Her instinct is to switch off everything at once when the maintenance window opens.

That plan risks the notes. Stop the sandboxes while the server is still running, because sandboxes stopped without a running server lose any memory store files that they haven't saved yet.

On Kubernetes, this means stopping the dispatcher, which manages sandboxes, and deleting the sandbox pods before scaling the server's Deployment to zero. On Docker Compose, let idle sandboxes save their files, run `docker compose stop sandbox`, and leave the rest of the stack up, because the backup needs its database.